Can an app show Claude's notes between tool calls under zero data retention? The feature, called progress updates, is eligible, although restrictions apply to Covered Models. It's a beta on select models and requires `thinking-display-updates-2026-08-18` with each request. The eligibility is stated for one endpoint, which is the Messages API's `/v1/messages` when the request includes `thinking`.